The `/model` command in Claude Code, Anthropic's agentic coding tool for the terminal, gained a search box in version 2.1.334. The box is shown only when the model list has more than 25 entries, and what the user types is matched against both model names and model IDs. To use `s` or the number keys, the user presses ↓. The changelog entry cites anthropics/claude-code#99239 and anthropics/claude-code#107237.